Reviewers have left a string of comments on a museum's grant application, and the writer still has two sections and a budget table to complete. The director wants to see every alteration, and the numbered headings must survive because other pages refer to them.

Claude for Word, part of Anthropic's Claude for Microsoft 365, is made for this kind of document work. It edits with tracked changes, the Word feature that marks each edit for review, so the director can see what was altered. It responds to comment threads and updates content using company styles.

For the missing parts, the writer points Claude at a brief, a dataset, or a thread, such as the exhibition brief or the cost data. Claude then drafts sections in the writer's heading styles, populates tables in place, and keeps the numbering intact.